**Q: I'm new to agents. When people say the Python SDK "compacts" the conversation for me, what does it actually do?**

Compaction means replacing a long conversation with a short summary of it. With the `compaction_control` parameter in the Anthropic Python SDK (0.74.1 or later), the SDK monitors token usage per turn. As the Claude Cookbook tutorial of November 24, 2025 describes it, crossing the threshold makes the SDK do the following:

1. Inject a summary prompt as a user turn.
2. Have Claude write a summary wrapped in `<summary></summary>` tags. The tags aren't parsed; they help guide the model.
3. Clear the conversation history.
4. Continue the task with only that summary.

This SDK-based method suits older models, or using a different, cheaper model for summarizing. Opus 4.6 users are advised to use server-side compaction.